`phone:delete:monitoring_group_member:admin` is a Zoom Phone granular OAuth scope that covers two API endpoints. In the Zoom plugin's granular scopes reference in anthropics/knowledge-work-plugins, it is listed for "Remove a member from a monitoring group" and also for "Remove all monitors or monitored members from a monitoring group". The variant `phone:delete:monitoring_group_member:master` is listed for the same two endpoints, so the single removal and the remove-all operation have identical scope names.